**Q: The healthcare plugin in `anthropics/healthcare` bundles MCP servers for CMS Coverage, ICD-10 and the NPI Registry. I take it the fraud-detection pipeline calls those live while it screens claims?**

No, the pipeline does not depend on them. The deterministic pipeline of Anthropic's fraud-detection skill reads its enrichment data from local cached files. `scripts/fetch-enrichment.js` fetches them into `$CLAUDE_HEALTHCARE_DATA/fraud-detection/data-cache/enrichment/`, where `$CLAUDE_HEALTHCARE_DATA` is the plugin's data parent directory, and `scripts/enrichment.js` loads them. The skill gives the benefits as no runtime auth, no drift and fully reproducible runs. The three bundled MCP servers are meant only for interactive exploration during the Adjudicate and Synthesize stages, the two stages where the model works.